Model support for token counting on the Claude API extends to all active models. The feature, exposed as `messages/count_tokens`, estimates a message's input tokens before sending. Supported model IDs include `claude-fable-5-2`, `claude-mythos-5-2`, `claude-mythos-preview`, `claude-opus-5-6`, `claude-sonnet-5-6`, `claude-haiku-5-5`, `claude-haiku-4-5-20251001`, `claude-opus-4-8`, `claude-sonnet-4-6` and `claude-opus-4-5-20251101`, and this list is not complete.